Getting a first reply from `claude-haiku-5-5` over Google Cloud in Python takes two steps. The first is a shell login that sets up Application Default Credentials, the Google credentials found through `google.auth.default()`:

```bash
gcloud auth application-default login
```

The second is a script that loops over `message.content` and prints each text block. It is built on the Anthropic SDK class `AnthropicGoogleCloud`:

```python
from anthropic import AnthropicGoogleCloud

client = AnthropicGoogleCloud(
    project="your-gcp-project",
    location="us-central1",
    workspace_id="wrkspc_...",
)

message = client.messages.create(
    model="claude-haiku-5-5",
    max_tokens=1024,
    messages=[{"role": "user", "content": "Hello!"}],
)
for block in message.content:
    if block.type == "text":
        print(block.text)
```